The configuration template for a genealogy research assistant has an empty `client_id` line. Its developer has working signed JWTs and wonders whether the field can stay blank, or hold a made-up product name.

Neither works. The value comes from an OAuth app, which in Claude Platform OAuth is the registration in your Claude organization (your company's organization account with Anthropic) that identifies your product to `auth.claude.com`. An OAuth app has a client ID, a name, a logo, a homepage, and redirect URIs, so those are the details to have ready for the genealogy product.

The client ID goes in the body of every `POST` to the pushed authorization request, token, and revocation endpoints, and it's required even alongside a client assertion, the signed JWT that authenticates the app. At the first two endpoints, an unknown client ID returns `invalid_client`. Claude Platform OAuth is a beta service.